Seconds matter to a campsite-booking agent on `claude-opus-5-5`, and its browser waits until Claude's full response has arrived before clicking anything. That's the default for the SDK tool runner: a turn's calls run after the response ends.

For the browser and computer toolsets, in beta in the Python and TypeScript SDKs, early start lets a call begin while the response is still streaming. The developer passes two options to the tool runner: `stream=True` and `run_tools_eagerly=True`, or `stream: true` and `runToolsEagerly: true` in TypeScript.

The trade-off matters for a "Reserve" button. A call that has started can't be taken back. If the response is then cut off, at `max_tokens` for example, or the developer's loop stops early, the click still happens and Claude never reads its result. A campsite could be booked with no result for it in the conversation.